**First time doing this. Before I open the custom connector form in Claude Tag, what should I collect? Can I just use my own login for the API?**

Don't use your personal login. A custom HTTP API connector in Claude Tag calls for a service-account credential, meaning an API key, a token, or an OAuth client.

Gather two more things from the service. One is the API host, for example `api.example.com`. The other is how the API authenticates: which header or which flow it expects. That second detail decides your choice in the form's **Credential type** field. If you can't tell which type fits, read the service's own API authentication docs, which state the header or flow it wants.